**Q: I wrote a helper around `pagination.PageCursor` for service accounts and assumed every organization list call in the Anthropic Go SDK returns that type. Listing invites doesn't fit it. What am I missing?**

Invites use a different pagination type. The beta method `client.Beta.Organization.Invites.List` takes a context and an `anthropic.BetaOrganizationInviteListParams` query, calls GET /v1/organizations/invites, and returns `*pagination.Page[anthropic.BetaOrganizationInvite]`.

```go
// query is an anthropic.BetaOrganizationInviteListParams
page, err := client.Beta.Organization.Invites.List(ctx, query)
// page is a *pagination.Page[anthropic.BetaOrganizationInvite]
```

Your assumption does hold for three other beta services under `client.Beta.Organization`: the `List` methods of `ServiceAccounts`, `ServiceAccounts.Workspaces` and `ExternalStorage` all return `*pagination.PageCursor`. A helper typed for `PageCursor` suits those three, while invite lists need code written for `Page`.